**Merged updates sound like nothing ever gets lost. Are there exceptions I should know before touching our `multiagent_20261001` agent?**

There are two. In Claude Managed Agents (beta), an update merges into the stored `multiagent` block when both use `multiagent_20261001`, yet these parts are replaced rather than merged:

1. A `predefined_agents` list, found under `subagents` or `workflows`. Whatever list you send becomes the new list, so include every agent that should stay in it.
2. A setting sent with a new `type`, for example `{"type": "disabled"}`. It replaces the stored setting, and any fields you leave out of it take their defaults instead of their previous values.

Settings that you omit entirely still keep their stored values.